A game studio's engineering lead, Tomasz, has been pasting the same house rules into every coding session in Claude Desktop. He also wants Claude Code to keep no memory of its own in those sessions.

His administrator can set both in the JSON on the **Claude Code** page of the Enterprise Admin Console, under **Organization settings > Products > Claude Code**:

```json
{
  "autoMemoryEnabled": false,
  "claudeMd": "Run the unit tests before proposing a commit."
}
```

With `autoMemoryEnabled` set to `false`, Claude Code's own memory is off in Code sessions on the computer. The text in `claudeMd` becomes instructions that Claude follows in those sessions. Both settings take effect in Claude Desktop 20.24353.0 or later, and values saved before that version apply too, so the administrator should reread any older text in the JSON.